**Q: I heard outcomes with rubrics are the way to start every Claude Managed Agents session. Mine answers support questions and updates tickets. Do I really need a rubric for that?**

No. `user.define_outcome` with a rubric is the default only when the job is one deliverable. A plain `user.message` kickoff fits three other shapes:

- conversational sessions
- agents that answer a stream of questions or requests
- runs that change records in outside systems, such as tickets, and don't produce an artifact

Your agent matches the second and third: it handles a flow of questions and it edits tickets. Start its sessions with `user.message`, and don't define an outcome per answer. The two kickoffs are alternatives, so a session begins with one of them and never both.